Trimming the trailing newlines or stripping the status lines from a thinking block before passing it back to the Claude Messages API would alter the block, and it should be returned unchanged. The usual rules for sending thinking blocks back apply whether a block holds a summary or status lines. Those status lines are thinking titles, the beta feature requested by streaming with `thinking.display` set to `"titles"` and the `thinking-display-titles-2026-12-01` beta.